**Too many console screens for one question**

Rosalind administers nCino for a regional lender. A typical morning means opening one console page after another to work out why a setting behaves the way it does, and she would prefer to type the question in plain words.

The nCino MCP, listed in the Claude marketplace, is meant for this. It is a connector that links Claude to an nCino environment. Its listing describes the purpose as "Manage and troubleshoot your nCino configuration with Claude." Administrators work through conversation instead of clicking through the console.

Rosalind starts from the "Add to Claude" button on the marketplace listing and authenticates with her nCino identity. After that, she can put her configuration questions to Claude in a chat, and Claude reaches her nCino environment through the connector.